**Is there an API call that shows which Slack workspaces our organization has set up for Claude Tag?**

Yes. The Claude API has a beta endpoint for this, List Slack Workspaces: `GET /v1/organizations/claude_tag/slack_workspaces`. It lists the set-up Slack workspaces that your organization owns. The order is newest first by `created_at`, the time each workspace was set up, so the most recent one leads the `data` array. The endpoint accepts two optional headers, `anthropic-version` and `anthropic-beta`. A request with both looks like this:

```bash
curl https://api.anthropic.com/v1/organizations/claude_tag/slack_workspaces \
    -H 'anthropic-version: 2026-10-21' \
    -H 'anthropic-beta: experimental-claude-tag-2026-10-21' \
    -H "Authorization: Bearer $ANTHROPIC_API_KEY"
```